**Choosing a model-driven hook type in Claude Code**

The deciding question for a judgment-based hook in Claude Code is where the evidence lives. If everything needed is already in the input data that the event passes to the hook, pick `type: "prompt"`. If the answer depends on what the codebase really contains, for example whether the unit tests pass, files have to be inspected or commands run, and that calls for `type: "agent"`. Agent hooks carry an experimental label and may change in later releases, which is why production workflows should lean on command hooks.